A student at a consumer protection clinic starts onboarding with `/legal-clinic:ramp` and is told that the clinic hasn't been set up yet. He asks the law school's IT technician what went wrong. The technician finds the cause in how the ramp skill of Anthropic's legal-clinic plugin (repository anthropics/claude-for-legal) loads its context. It reads this file:

```
~/.claude/plugins/config/claude-for-legal/legal-clinic/CLAUDE.md
```

The file holds the clinic profile, practice areas, jurisdiction, handbook path, supervision style and practice-area templates. When it is missing or still contains placeholders, the skill tells Claude to say: "The clinic hasn't been set up yet. Ask [supervising professor] to run `/cold-start-interview` first."

The fix therefore belongs to the supervising professor, who runs `/cold-start-interview`. After that, the student runs `/legal-clinic:ramp` again.